Tools plugged into the reference custom tool loop, the restartable TypeScript client for Claude Managed Agents (beta), carry one design requirement: they should be safe to repeat. A custom tool is one that your own client executes through the `callTool` function you write. When the client process dies while such a tool is still running, the loop runs that tool again after it restarts. Design each tool so that a second execution with the same input does no harm, even when the first execution got partway through its work.